While drawing a data-flow diagram for a recipe app, a developer reaches the step where Claude turns pasted recipes into fixed-shape JSON. She wants to label what stays on the platform afterward: the recipe text, the reply, or the field definitions.

Claude's structured outputs feature has qualified eligibility for zero data retention (ZDR), and restrictions apply to Covered Models. Under it, the prompts and Claude's outputs are not stored. The JSON schema is the only thing cached, and it is kept for up to 24 hours since its last use.

Her app also has a tool that saves ingredients, marked `strict: true`. That is strict tool use, and the same terms cover it because it runs through the same grammar pipeline. On the diagram, the schema gets the cache label, while the recipe text and the reply do not.